### HIPAA status of session budgets

*Is HIPAA eligibility decided per feature within Managed Agents? I'm wondering whether session budgets have a status of their own, given that they only deal with dollar amounts.*

They share the status of the product as a whole. Claude Managed Agents, currently in beta, is not eligible for HIPAA, and that applies to all of its sub-features. Session budgets, the hard US-dollar caps that the platform enforces on a single session, are one of those sub-features, so they are not eligible either.

Keep this separate from zero data retention (ZDR). Managed Agents is also not eligible for ZDR, but ZDR has an exception for self-hosted Managed Agents under Legacy ZDR. That exception concerns ZDR, not HIPAA.